An automation lead at a travel agency has built several useful lookups in Celigo. The agency now runs an AI assistant outside Celigo, and she wants that assistant to be able to call those lookups instead of having someone rebuild them elsewhere.

The answer on the Celigo platform is an MCP server resource. Celigo MCP server resources are endpoints that expose Tools and builder-mode APIs to external AI agents and MCP clients. The Celigo plugin in the Claude marketplace includes the `building-mcp-servers` skill for building these resources. Its uses include creating MCP servers and linking tools or APIs. Her plan fits both: create the MCP server, then link the existing Celigo tools or builder-mode APIs to it so that the outside agent can reach them through the endpoint.